**One-off deck needs a different brand look than my default. How?**

Pick the design system before you send the request. In the message box, open + > Design system and choose the one you want, then send your request for the deck. Claude Slides builds that deck with the chosen design system's fonts and colors instead of the default it would otherwise use, which is your own default if you've set one, or your organization's unless you've turned that off for yourself. The order matters: make the selection first, then submit the request.